**`/autocompact` as a fix for thrashing in Claude Code**

Running `/autocompact` at the Claude Code prompt is one recovery step for the `Autocompact is thrashing` error, which appears when the context keeps refilling to the limit after automatic compaction. Check what the command shows. If it displays `auto (400k tokens)`, raise the auto-compact window to 1M with:

```
/autocompact 1M
```

After changing the window, send your prompt again.